Four different bucket names, two AWS regions, and the same refusal every time: that is the afternoon of a TypeScript developer building a hiking trail guide, who wants Claude workspace safety data kept in the company's own S3 bucket. He hasn't yet read the body of the failed response.

That body has the answer. He is registering a bucket for customer-owned storage, part of Enterprise Frontier Safeguards (EFS, in beta), which keeps a workspace's Sealed Safety Data in a bucket in your own cloud account. When the Admin API refuses a request, the TypeScript SDK's error text contains the whole response body, and the field to read is `error.details.error_code`.

If its value is `organization_not_eligible`, customer-owned storage isn't available to his organization. The code describes the organization, not the `bucket_name` or `region` that he has been changing in `provider_config`.